Two version numbers decide the license of the Claude C# packages around API version `2026-10-21`. The main `Anthropic` package becomes Apache 2.0 at 13.0.0, and each of the six other packages does so at its own 1.0.0. Anything older stays under the MIT License. The six whose 1.0.0 release carries the change are `Anthropic.Aws`, `Anthropic.Bedrock`, `Anthropic.Foundry`, `Anthropic.GoogleCloud`, `Anthropic.Mcp`, and `Anthropic.Vertex`.